`ANTHROPIC_BASE_URL`, `ANTHROPIC_ENVIRONMENT_ID`, and `ANTHROPIC_ENVIRONMENT_KEY` are the three values that the `cma-server-admin` CLI prints, and they let workers from Anthropic's hosted Managed Agents service switch to a self-hosted server. Give them to the process that polls for work, and launch it with the shell settings `histchars`, `HISTFILE`, and `INPUTRC`. Next, apply the production changes: session containers get the single-session work item's secret instead of the environment key, plus a reachable base URL. Finally, verify each session's image against the custom sandbox image requirements for packages, shell settings, and helper scripts.